Events emitted before a stream opens aren't delivered on that stream. For a second or third message to a self-hosted Claude Managed Agents session, this fixes the order of two Python SDK calls: `client.beta.sessions.events.stream` comes first, and `client.beta.sessions.events.send` runs within its `with` block.

```python
message = {
    "type": "user.message",
    "content": [{"type": "text", "text": "Which of those files is the largest?"}],
}
with client.beta.sessions.events.stream(session_id) as stream:
    client.beta.sessions.events.send(session_id, events=[message])
    for event in stream:
        print(event.type)
```